**From a queued session to a running Daytona sandbox**

To get managed-agent sessions out of a self-hosted environment's work queue and into Daytona sandboxes, a host process has to react when a run starts. In the claude-quickstarts Daytona demo the trigger is Anthropic's `session.status_run_started` webhook, checked using `client.beta.webhooks.unwrap()`. The queue is emptied by `client.beta.environments.work.poller(drain=True, auto_stop=False)`, and each claimed session is given a new sandbox in which `sandbox_runner.py` is uploaded and started. All of these steps belong to one FastAPI app, `daytona_webhook.py`.